**Q: Does launching Claude Code with `--model` count as pinning on Bedrock? I usually pass `--model opus`.**

Passing `opus` does not, because it is a model alias and names no specific version. On Amazon Bedrock, starting a session on a specific Sonnet or Opus version, with `--model` for example, makes Claude Code pin the matching alias to that version for that session. It also skips the startup check for the default model that your choice replaces. If you had already pinned that alias, it keeps the version you gave it.

Besides aliases, a model ID that Claude Code doesn't recognize also doesn't act as a pin when you start a session on it. An application inference profile ARN is one such ID.